**Fewer collisions with deny rules in Claude Code**

To cut down how often Claude attempts something that the user's settings block, Claude Code 2.1.353 (December 18, 2026) let Claude see the blocking rules themselves. Three settings were shared this way: `autoMode.hard_deny`, `autoMode.soft_deny` and `permissions.deny`. No provider was excluded. The feature that gained this behavior was auto mode.